Marcus wants a Python script that first has an agent study his authentication code and then, knowing what it found, rewrite it. The second step must remember the first.

The Python Claude Agent SDK does this with `ClaudeSDKClient`, which keeps one session going across queries. He builds `ClaudeAgentOptions` with the tools the agent may use, opens the client with `async with`, and sends both prompts through it:

```python
import asyncio
from claude_agent_sdk import ClaudeSDKClient, ClaudeAgentOptions


async def main():
    options = ClaudeAgentOptions(
        allowed_tools=["Read", "Edit", "Glob", "Grep"],
    )

    async with ClaudeSDKClient(options=options) as client:
        await client.query("Analyze the auth module")
        async for message in client.receive_response():
            print(message)

        await client.query("Now refactor it to use JWT")
        async for message in client.receive_response():
            print(message)


asyncio.run(main())
```

Each `receive_response()` loop reads the messages for the query just sent. The word "it" in the second prompt makes sense to the agent because the same client continues the same session.